When a consigned guitar sells, a secondhand instrument shop owes its owner a share. The shop's developer has an agent that works out the split and wants it to send the funds through the shop's own backend function, letting the server's automatic check decide.

Claude Managed Agents (beta) has a specific recommendation for any tool that can move money, including payments, withdrawals, transfers and payouts: a person approves each call. Set the tool's `permission_policy` to `{"type": "always_ask"}`, which holds every call for approval. `always_allow` is unsuitable because it lets calls through unchecked, and `auto` is unsuitable because the server's evaluation is not a human checkpoint.

The payout function here is a custom tool, meaning the shop's application runs it. The application should therefore not execute a payout call until a person has given approval.